The maintainer of an infrastructure-scripting assistant avoids limiting the planning model's length, picturing every plan chopped off at step three. The assistant uses the advisor tool (beta, type `advisor_20260301`) on the Claude Messages API: an executor model writes the scripts and consults a higher-intelligence advisor model.

Setting `max_tokens` on the advisor tool definition does more than cut text at a boundary. The server tells the advisor how many tokens remain in its budget, and the advisor shapes its answer to fit. A Python definition with Claude Opus 5.6 as advisor:

```python
tools = [
    {
        "type": "advisor_20260301",
        "name": "advisor",
        "model": "claude-opus-5-6",
        "max_tokens": 2048,
    }
]
```

Truncation remains possible. On Anthropic's hard reasoning benchmark (n = 40 per configuration), a 2048 cap truncated close to none of the calls, while 1024 truncated about 10 percent.